Whether a client can ask for a refresh token outright depends on the kind of Authorization Server it faces. Where OpenID Connect (OIDC) or its convention is in use, a scope exists for that explicit request, layered on top of the ordinary OAuth logic, and it is called `offline_access`. Without that convention, OAuth 2.1 offers no standard request mechanism: issuance rests on server policy and on client capabilities like the `refresh_token` grant type declared in metadata. This contrast is drawn in SEP-2207, a Model Context Protocol (MCP) proposal from 2026-02-04 that is kept as a historical record and yields to the current specification.